A documentation-site agent needs the latest copy of a shared notes file that many volunteers edit, and its user wouldn't expect Claude to trust it. On the Claude API, such text belongs only in a `tool_result` block. For models with preserved thinking, such as Claude Opus 5.5, the app can append the tool call itself.

It declares a file-reading tool on the first request (or later, in a system message) and answers Claude's calls to it. After the next user message, it appends this pair, and Claude answers afterward:

```json
[
  {
    "role": "assistant",
    "content": [
      {
        "type": "tool_use",
        "id": "toolu_app_agents_md_1",
        "name": "read_file",
        "input": { "path": "AGENTS.md" }
      }
    ]
  },
  {
    "role": "user",
    "content": [
      {
        "type": "tool_result",
        "tool_use_id": "toolu_app_agents_md_1",
        "content": "The file's text"
      }
    ]
  }
]
```

Both messages stay in place. Each new version of the file gets another pair with a new `id`.